Where a trial's main outcome is a proportion, the sample size depends on the gap between two expected rates, written P2 - P1, with P1 for the control group and P2 for the treatment group. A chi-square test or Fisher's exact test is the planned analysis, generally at two-sided alpha 0.05 and 80% power, with participants allocated 1:1 unless the protocol names another ratio. This is how the clinical-trial-protocol skill in Anthropic's anthropics/healthcare GitHub repository structures Section 9.2 for binary endpoints.